**Verifying Bedrock's auto mode checks on a direct connection**

To confirm that Amazon Bedrock is reviewing Claude's actions ahead of execution in the main Claude Code conversation, first consider how you connect, since a gateway or proxy calls for a separate debugging procedure. Direct connections need Claude Code v2.1.319 or later. Switch to auto mode, send a prompt on a supported model, and let the reply arrive. After that, run `/status` and look for `Enabled` in the row labeled **Auto mode server**.